The Lusha plugin for Claude performs CRM enrichment: it fills in missing emails, phones and firmographics (descriptive data about a company), then pushes the records to Salesforce, HubSpot, Zoho, Pipedrive or SalesLoft. For cases where Lusha has no match, its Claude marketplace listing describes waterfall enrichment, which adds other sources.